**Pausing agents again after a database restore**

Pausing agents again is an administrator's job after a self-hosted Claude Managed Agents database restore, done while workers and applications remain stopped. If you listed the paused agents before the restore, pause each one that you noted. If you couldn't, read `GET /v1/agents?include_archived=true` now and note each agent whose `status.type` is `pausing` or `paused`. That list lacks pauses made after the backup, so pause every agent, archived ones included. Later, unpause an agent that you didn't note only if you're sure it wasn't paused before the restore.